A volunteer-scheduling tool for a food bank has Claude's reasoning switched off. Now and then a reply opens with a confident roster, then notices halfway through that one person is booked twice.

The cause lies in how Claude writes: one token at a time, where a token is a word or part of one. Without thinking, the opening words already are the answer, which leaves no room to try an idea or catch a mistake beforehand. Thinking supplies that room. Claude restates the problem, tests approaches, checks results and drops paths that don't hold up, and then writes the answer from that work.

Turning it on in the Messages API, using the Python SDK and Claude Opus 5.6:

```python
import anthropic

client = anthropic.Anthropic()

response = client.messages.create(
    model="claude-opus-5-6",
    max_tokens=16000,
    thinking={"type": "adaptive"},
    messages=[{"role": "user", "content": "Build Saturday's roster from these availabilities: ..."}],
)
```

Thinking counts toward `max_tokens`, so the limit has to cover it and the roster.